**A coworker said `/terminal-setup` always fixes the Option key in Apple Terminal. Should I just run that for Claude Code?**

It depends on your macOS version. Claude Code's `/terminal-setup` command and the first-run terminal setup prompt enable the Option setting only on macOS 26 and earlier. Both also turn off your Terminal profile's audible bell, although `/terminal-setup` leaves the bell unchanged in screen reader mode.

The manual route takes a moment: in Apple Terminal, open Settings → Profiles → Keyboard and check "Use Option as Meta Key". With that box checked, Terminal sends Option as a modifier, and Claude Code shortcuts such as Option+Enter for a newline and Option+P for switching models respond.